**Q: I'm a bit nervous about hooking Claude up to our Prefect Cloud account. If I add the Prefect plugin, could Claude end up changing or cancelling our flows?**

Not through this plugin's tools. The Prefect plugin in the Claude marketplace, listed under the tagline "Inspect Prefect workflows," connects Claude to Prefect Cloud for the purpose of inspecting workflows, and its listing states plainly: "The hosted tools are read-only." Claude can look at what exists in Prefect Cloud and report on it, but the hosted tools the plugin provides do not write to or modify anything there. You add it from its marketplace page with the "Add to Claude" button.